A market-research product turns interview transcripts into briefs with Claude Fable 5.2. Finance wants lower token use, while a product manager wants to pay for the strongest possible setting. The developer needs a way to settle it.

The effort level is the control here, and its returns are not linear. Claude Fable 5.2 delivers most of its capability gain at `high`. Beyond that, at `xhigh` and `max`, gains are uneven and depend on the task, so going higher guarantees nothing for these briefs.

Going lower is worth a test. The step from `medium` to `high` raised scores on most of the coding and knowledge-work evaluations that Anthropic tracks, but it also uses more tokens and more time. The developer runs the product's evals at both levels, moves to `medium` for every brief type where quality holds, and keeps `high` for the types where scores drop.